**Sometimes the cited block is "green", sometimes "grass_color: green". How do I handle both?**

Both shapes are valid in the Claude API. When citations are enabled and you prompt for one "field: value" line per field, text blocks don't correspond one-to-one to lines: a cited block can hold only a value or a complete line. Rebuild the lines yourself. Read the blocks in order, append their text to the current line, start a new line at each newline character, and give a block's `citations` to every line that contains part of its text. In Python, with `content` as the response's content list in dictionary form:

```python
lines = [{"text": "", "citations": []}]
for block in content:
    if block["type"] != "text":
        continue
    for i, part in enumerate(block["text"].split("\n")):
        if i > 0:
            lines.append({"text": "", "citations": []})
        lines[-1]["text"] += part
        if part:
            lines[-1]["citations"].extend(block.get("citations") or [])
```